*I assumed Section was an AI company from day one. Is that right?*

It isn't. Section began as a leadership training provider that aimed to build "the business school of the future." The turn toward AI upskilling came in early 2023, after CEO Greg Shove started exploring generative AI. In Anthropic's case study on Section, Shove says he quickly saw AI as a technological shift akin to the early internet, which had been a huge boon to his own career. He recalls telling the team, "We'll be infusing AI into every aspect of our business, from optimizing internal operations to completely reimagining our learning experience."